**Writing a block entry in the right shape**

Mei, a data engineer, wants Claude Code to stop loading an MCP server called `filesystem`. Her first draft was a plain list of names. Her second put a name and a URL into one object. Neither matches the format.

In Claude Code, `deniedMcpServers` is an array of objects, and every object carries exactly one key: `serverName`, `serverCommand` or `serverUrl`. To block by name and by URL, she writes two separate objects. For the name alone, her `settings.json` looks like this:

```json
{
  "deniedMcpServers": [
    { "serverName": "filesystem" }
  ]
}
```

A colleague had suggested an empty array as a quick way to shut everything off. That does nothing, because an empty `deniedMcpServers` array blocks no server. The default is unset, which likewise leaves every server unblocked by this setting.